**Comparison: a client review by hand and with Claude for Financial Advisors**

Anthropic's page for the webinar "Inside Claude for Financial Advisors" describes two versions of a client review. One is the manual routine, which Anthropic says leaves most advisors spending more of the week on preparation and follow-up than with clients. The other uses Claude for Financial Advisors, Anthropic's offering for advisory firms. In the table, CRM means the customer relationship management system, and the custodian is the institution holding client assets.

| Step | By hand, as Anthropic describes it | With Claude for Financial Advisors |
|---|---|---|
| Preparing the review | The advisor may have to pull from the CRM, the custodian, portfolio reporting, the financial plan and last meeting's notes | Claude pulls from the CRM, custodian, portfolio reporting and meeting notes to prep the review |
| Handling follow-ups | Each one is logged by hand | Claude drafts them, and the advisor reviews and approves |

Drafting extends past follow-ups. CRM updates and compliance checks are handled the same way: Claude produces the draft, and it goes to the advisor for review and approval.

That approval step also appears on Anthropic's list of the controls that regulated firms need, where it is stated as advisor approval on every action. The list has two more entries. One is audit trails, and the other is that there is no training on clients' data.